Two kinds of chores fill a wedding photographer's week. Some come up once and need doing right then. Others follow the same pattern every time something happens, and she would like those to run as a standing routine. She wonders whether she needs a separate tool for each kind.

According to its listing in the Claude marketplace, the Zapier plugin covers both. The listing says: "Run one-off actions or build automations with triggers and actions." For the chore that comes up once, she would run a one-off action, meaning a single task executed on its own. For the repeating chore, she would build an automation, which combines a trigger (the event that starts it) with actions (the tasks it then performs). The plugin's listing is at claude.com/marketplace/plugins/zapier.